Extra pay for working a holiday is added only when the business owner has a stated policy for it; without one, no premium is presumed. Paid time off (PTO) in a week with overtime is a case where an assumption is allowed, since PTO usually does not count toward overtime hours, but the assumption has to be spelled out. Both points are overtime edge cases in the anomaly rules of the payroll-prep skill in Anthropic's Small Business plugin.